**Troubleshooting guide: commands that fail under srt on macOS**

Anthropic Sandbox Runtime (srt) starts processes with minimal access, so some macOS commands fail until a setting is changed. The symptoms below map to documented causes.

**`open` or `osascript` fails with AppleScript error `-600` ("Application isn't running") or LaunchServices errors `-10822` or `-54`.** The sandbox is blocking Apple Events and Launch Services open requests, which affects anything that opens URLs or scripts other apps via AppleScript. Setting `allowAppleEvents` (default false) permits them. The README warns that this ends code-execution isolation, because applications launched via `open` start with no user prompt and run outside the sandbox's filesystem and network restrictions. Scripting already-running apps additionally depends on the user's per-app TCC automation consent.

**A command that allocates its own pseudo-terminal (pty) lacks access.** Set `allowPty` (default false). The seatbelt profile then carries `(allow pseudo-tty)` along with read, write and `ioctl` on `/dev/ptmx` and `/dev/ttys*`. Linux and Windows do not read this option.

**A Go tool such as `gh`, `gcloud`, `terraform` or `kubectl` cannot verify TLS certificates while `httpProxyPort` is used with a MITM proxy and custom CA.** These programs need `com.apple.trustd.agent`, which `enableWeakerNetworkIsolation` (default false) makes reachable. Enabling it opens a potential data exfiltration vector through the trustd service.

**Node's `fetch` fails under `default: "allow"`, the mode that restricts only the network and indirect routes to it.** srt sets `NODE_USE_ENV_PROXY=1` in that mode, but only Node 22.21 or later, or 24.5 or later, acts on it; an older Node's `fetch` ignores the proxy. The same mode gives commands their own `TMPDIR` under `/private/tmp`, where Unix sockets may be created and `tmux` starts a server.